**An inventory workbook, generated and saved in Python**

To end up with an inventory spreadsheet on disk, a Python program asks Claude through the Messages API to build it, collects the file IDs from the response's code-execution results, and pulls each file's name and content from the Files API before writing it out. Generation relies on the `xlsx` Agent Skill in `container` plus the `code_execution_20250825` tool.

```python
response = client.messages.create(
    model="claude-opus-5-6",
    max_tokens=4096,
    container={"skills": [{"type": "anthropic", "skill_id": "xlsx", "version": "latest"}]},
    messages=[{"role": "user", "content": "Build a sample inventory workbook"}],
    tools=[{"type": "code_execution_20250825", "name": "code_execution"}],
)
ids = [f.file_id for item in response.content
       if item.type == "bash_code_execution_tool_result"
       and item.content.type == "bash_code_execution_result"
       for f in item.content.content]
for file_id in ids:
    file_metadata = client.files.retrieve_metadata(file_id=file_id)
    file_content = client.files.download(file_id=file_id)
    file_content.write_to_file(file_metadata.filename)
```